Auto-update in the Legal Builder Hub plugin, part of Anthropic's claude-for-legal GitHub repository, is off by default, according to the notes in the plugin's README. Those notes say a user can turn it on per skill if they trust the skill's source. The same README also states that the auto-updater requires explicit approval for each update and has no auto-apply mode.